Delete Session (Amazon Bedrock), the Claude API beta endpoint that permanently deletes a Managed Agents session, can be called with this complete curl command:

```bash
curl https://bedrock.$AWS_REGION.amazonaws.com/anthropic/v1/sessions/$SESSION_ID \
    -X DELETE \
    -H 'anthropic-version: 2026-10-21' \
    -H 'anthropic-beta: managed-agents-2026-04-01' \
    --aws-sigv4 "aws:amz:$AWS_REGION:bedrock" \
    --user "$AWS_ACCESS_KEY_ID:$AWS_SECRET_ACCESS_KEY" \
    -H "x-amz-security-token: $AWS_SESSION_TOKEN"
```

The command combines the regional URL, the `DELETE` method, the version and beta headers, and AWS SigV4 authentication. `$SESSION_ID` holds the identifier of the session to delete.